# Worked example: a leaked billing key in a Claude Tag Bundle

A support team's Claude Tag Bundle, a container that can hold credentials for outside services, has a credential for `billing.example.com` so that Claude can call the billing API from Slack. The team learns that the API key has leaked and decides to cut off Claude's use of it. The organization is on Claude Enterprise, so it can use the Claude Tag API, which is in beta.

The engineer begins by checking the credential's `read_only` field. A value of `true` would mean the API can't remove it and the deletion has to happen in claude.ai. Here it is `false`, so the ID is enough. With a key that has the `write:claude_tag` scope, she runs this Python code:

```python
import anthropic

client = anthropic.Anthropic()

deleted = client.beta.organization.claude_tag.bundles.credentials.delete(
    "apc_01SvpyRQK3nN6eH9uhRA7n1q",
    bundle_id="capp_011CZkZjLP1cWxj5EtMmdgbq",
)

print(deleted.bundle_credential_id)
```

The response reports which credential was removed in `bundle_credential_id`. Other SDKs spell that field differently: `bundleCredentialId` in Java, `bundleCredentialID` in PHP, and `BundleCredentialID` in C# and Go.

Within about a minute, Claude loses the access that the credential provided. The incident isn't closed yet, though. The billing service still accepts the leaked key, because removing it from the Bundle doesn't invalidate it there. The engineer revokes the key at the billing service as a separate step.

Deletion is permanent. When the team wants Claude to reach billing again, it has to add a credential anew and supply a secret from its own records.